"Code Red" was a strategy Zapier implemented in March 2023. Under it, the company paused normal business operations to hold a company-wide AI hackathon. Anthropic's Claude Enterprise case study on Zapier reports that the event generated 150 ideas and 60+ submissions from the company's 360-person team, and presents it as part of Zapier's commitment to AI adoption.